The terminal view of `ant beta:sessions connect` (ant CLI 1.32.0 or later) displays a Claude Managed Agents conversation live. It lists messages and tool calls, and reports the duration and outcome of each call. A status bar indicates whether the session is running, idle, or waiting for your approval. For a session that is `terminated` or deleted, the view is read-only.